**Our observability collector takes gRPC. Can the Claude apps gateway send Claude Code telemetry to it?**

Not over gRPC. The Claude apps gateway, the self-hosted service between Claude Code and your model provider, supports the OpenTelemetry Protocol (OTLP) over HTTP only, and OTLP/gRPC is unsupported. A destination has to accept OTLP/HTTP to receive the gateway's telemetry.

Over HTTP, both protobuf and JSON encodings work. The gateway fans telemetry out, relaying the exports it receives from Claude Code to the destinations listed in `telemetry.forward_to`, and it stamps each export with identity. If no destination is configured for a given signal, the gateway accepts that signal and discards it.